# Briefing: Zoom Events Scopes for Attendee Actions, Co-Editors and Emails

**Document.** The Zoom plugin in anthropics/knowledge-work-plugins helps Claude users plan, build and debug Zoom integrations. Its oauth skill carries a reference titled Granular OAuth Scopes, which cites Zoom's page at https://developers.zoom.us/docs/integrations/oauth-scopes-granular/ and gives the scope strings for each API endpoint.

**Two forms per endpoint.** Across six Zoom Events groups (Attendee Actions, Co Editors, Emails, Event Access, Events and Exhibitors), each row of the reference holds a pair: a base scope and its `:admin` variant. The pair `zoom_events:read:event` and `zoom_events:read:event:admin` is typical. The scopes below are base forms, and each has an `:admin` counterpart.

**Attendee Actions.** Four endpoints cover two operations at two levels. The read scopes name a `list_` resource, and the update scopes name a `batch_` resource.

| Level | List | Update |
|---|---|---|
| Event | `zoom_events:read:list_attendee_actions` | `zoom_events:update:batch_attendee_actions` |
| Session | `zoom_events:read:list_session_attendee_actions` | `zoom_events:update:batch_session_attendee_actions` |

**Co Editors.** This group has two endpoints. "Add or remove event co-editors" is paired with `zoom_events:write:coeditor`, so removal uses a `write` scope and the group lists no `delete` scope. "List coeditors" is paired with `zoom_events:read:list_coeditors`. The scope strings spell the word without a hyphen.

**Emails.** Both endpoints in this group are read operations. The sent status of event emails is listed through `zoom_events:read:list_emails_status`, and event email types through `zoom_events:read:list_email_types`. The first string uses the plural `emails` and the second the singular `email`.